**The `agent` argument when creating a multiagent session (Python)**

`agent`, passed to `client.beta.sessions.create` in the Python SDK, identifies the agent that a Claude Managed Agents (beta) session runs. For a multiagent setup it takes the ID of the lead agent:

```python
session = client.beta.sessions.create(
    agent=lead_agent.id,
    environment_id=environment.id,
)
```

The lead then delegates as needed to the saved agents in its `subagents.predefined_agents` list. Inline agents, which it defines on the spot without saving them, are also available unless they have been turned off. These settings belong to the `multiagent_20261001` type, which isn't available on Amazon Bedrock.